**Audit questions for an existing commerce agent eval suite**

These questions draw on Anthropic's guide to the anatomy of effective commerce agents, written by Ali Shazal and Matthew Koen and dated September 2, 2026.

**Does the suite cover all five types?** The guide lists core requests, context-dependent requests, safety and brand cases, interface evaluations, and requests that belong to multiple capabilities at once.

**How many cases start from a clean state?** The authors reported that most suites they had observed were heavy on such cases. A behavior that emerges only after a busy first turn or an earlier contradiction will not show up in a case with a clean start. A share of the suite should begin from histories that are long, messy, or contradictory.

**Is dependence on context tested?** Look for cases in which the user refers to something on screen, a constraint carries over from an earlier turn, or the agent writes against an existing cart.

**Do memory cases check all three things?** The guide places memory among the context-dependent requests. A memory case should verify that the memory was extracted, that it was retrieved, and that it changed the answer.

**Is the rendered interface graded?** Interface evaluations should establish that the right component appears, that item caps are respected, and that no internal identifiers appear in the text the user reads.

**What happens when there is nothing to show?** The guide asks for timeouts and empty results to be tested as part of the interface evaluations.